**The trust dialog and `--worktree` in Claude Code**

Claude Code's trust dialog must be accepted for a directory before you start an interactive session there with `--worktree`, the flag that creates a git worktree and launches Claude in it. In a directory you haven't trusted, run `claude` once and accept the dialog. Without that trust, Claude Code exits with an error. The non-interactive form `claude -p --worktree` can skip the step, unless `--restricted` is passed as well.

```bash
claude                          # accept the trust dialog once
claude --worktree feature-auth
```